**Expired URLs and mismatched secrets in RTMS handshakes**

A short TTL (time to live) limits how long the signaling URL of a Zoom Real-Time Media Streams (RTMS) session stays valid, so a bot whose signaling handshake closes immediately should be checked for an expired address. Configuration drift is another thing to rule out: the secret the bot holds should be the same as the one configured in Zoom Marketplace. According to the RTMS Bot guide in the partner-built Zoom plugin, from Anthropic's knowledge-work-plugins repository, the value to compare is `WEBHOOK_SECRET_TOKEN`.